IP allowlisting, which is in beta, limits where a leaked Claude Developer API key works once you turn it on. It addresses location, while a second control addresses time: a key expiration limits how long a leaked key stays usable. The expiration is set when you create the key in the Claude Console, and it can't be changed afterward.